**Q: I asked Claude to wrap its slide narration in `<narration>` tags. How do I parse that in Python, and what if the regex finds nothing?**

The Claude Cookbook uses `re.search` with `re.DOTALL` and raises an error reporting `stop_reason` when no complete block is found. Below, `narration_response` is the final message from the Anthropic Python SDK and `completion` is its joined text.

```python
import re

pattern = r"<narration>(.*?)</narration>"
match = re.search(pattern, completion.strip(), re.DOTALL)
if match:
    narration = match.group(1)
else:
    raise ValueError(
        f"No complete <narration> block found (stop_reason={narration_response.stop_reason!r}). "
        "If stop_reason is 'max_tokens', the response was truncated: raise max_tokens above."
    )
```

A `stop_reason` of `'max_tokens'` means that the response was truncated, so raise `max_tokens` on the narration request. The Cookbook's 27-page example uses 32000.